Testing an MCP App's app tools, entry points, or embedded websites in Claude calls for a remote server behind the connector. The route is to take one's own MCP server, expose it through a tunnel if it is running on one's own machine, and then add it to Claude as a custom connector. The example servers from the MCP Apps repository can't stand in for this, because Claude Desktop runs them locally.